# What averaging the grader scores means

Averaging is a simple way to combine the model grader score and the code grader score when evaluating code generated through the Claude API. It gives equal weight to content quality, which the model grader measures, and to technical correctness, which the code grader measures. In Python the equal weighting is written as:

```python
score = (model_score + syntax_score) / 2
```

The even split is not fixed. A developer can adjust the weights according to what matters more for the specific use case.